`client.messages.stream(...)` in the Claude API Python SDK supports fine-grained tool streaming (unbuffered tool input) once a tool has `"eager_input_streaming": True` beside `name`, `description` and `input_schema`. Events of type `input_json` expose each fragment as `event.partial_json`. After the loop, `stream.get_final_message()` gives `tool_use` blocks with the complete input in `block.input`.

```python
import anthropic

client = anthropic.Anthropic()

with client.messages.stream(
    max_tokens=65536,
    model="claude-opus-5-6",
    tools=[{
        "name": "write_report",
        "description": "Write a report",
        "eager_input_streaming": True,
        "input_schema": {
            "type": "object",
            "properties": {"body": {"type": "string"}},
            "required": ["body"],
        },
    }],
    messages=[{"role": "user", "content": "Write a report on volcanoes."}],
) as stream:
    for event in stream:
        if event.type == "input_json":
            print(event.partial_json, end="", flush=True)
    final_message = stream.get_final_message()

for block in final_message.content:
    if block.type == "tool_use":
        print(block.input)
```